The ReAct-style agentic loop is a design in which a model decides each next step instead of following a fixed plan. Genspark CTO Kay Zhu had been thinking about it since 2023, according to Anthropic's Genspark customer story. For two years he tested it against every new frontier model that came out, roughly every three months. The failures were always the same: the model fell into infinite loops, hit the same error repeatedly, or failed to recognize when it had enough information to stop.